When a Model Context Protocol client already has a known, reachable endpoint and wants live information inside the protocol, consistently across transports, the mechanism that fits is the `server/discover` RPC. When the client still needs to learn where to connect, it needs public metadata that can be cached and indexed, obtained out of band through HTTP-oriented discovery. SEP-2127 (created 2026-01-21) assigned that second role to MCP Server Cards.